item is a listing in the Claude marketplace on claude.com, found at claude.com/marketplace/plugins/item. Its tagline reads "Search, analyze, and act on CRM data." CRM stands for customer relationship management, the kind of system that holds records about customers. According to the listing, item lets a user browse, summarize, update, and analyze customer data directly from Claude.